# Decision guide: choosing an effort level for Claude Sonnet 5.5

On the Claude API, effort is the primary setting for how much Claude Sonnet 5.5 thinks. Quality, latency, and cost all move with it.

**Can I reuse my Claude Sonnet 5 level?** Don't carry it over. The same level name gives a different amount of thinking on Claude Sonnet 5.5, so run a new sweep on your own evals.

**Is a person waiting for a chat reply?** For chat and other latency-sensitive work, try `medium` or `low` first. Higher effort lengthens the wait before the reply begins. Move up when quality requires it.

**Is it agentic coding or multistep tool use?** Well-specified tasks start at `medium`; harder or longer ones move to `high`. Be aware that at `low`, Claude Sonnet 5.5 thinks briefly and can skip verifying a change.

**Neither agentic nor latency-sensitive?** Start at the Claude API default, `high`.

**Is `xhigh` or `max` justified?** Use them only where you have measured better quality, because both thinking and replies grow much longer. Two more effects come with these levels. First, the `between_tools` thinking setting, which runs the model without up-front thinking, isn't accepted, so up-front thinking stays on. Second, Claude Sonnet 5.5 becomes especially thorough: after finishing a task, it can begin review and verification rounds of its own, sometimes through subagents if your harness offers them, and it can fix related problems it spotted. That uses extra time and tokens. Routine work belongs at `high` or below, where the behavior is rare.

**Do I just want less thinking?** Lower the effort level. A system prompt request to think less doesn't reliably reduce thinking on Claude Sonnet 5.5.